The pre-meeting skill of Anthropic's Claude for Financial Advisors plugin allows one retry for a failed research dispatch, meaning a call to the subagent that reads a research platform. Four outcomes trigger it: the dispatch errors, is refused at the concurrent-subagent limit, hasn't come back, or returns `CANNOT CALL`. Claude is told to dispatch it once more, correcting the tool names where they were the fault. After a second failure, the research block is left out of the prep doc and Claude explains why in chat. Other failed reads are finished inline, but this is the exception: Claude never reads the research platform itself.